**Code Review for Claude Code: who can enable it**

Code Review for Claude Code can be enabled by Owners and Primary Owners of Team and Enterprise plans. They turn it on once for the organization and select which repositories to include. The owner role in the Claude organization isn't enough alone: the person also needs permission to install GitHub Apps in the GitHub organization. Organizations with zero data retention enabled don't have access to the feature.